**What were Rogo's success criteria for adopting Claude?**

Strib Walker, Head of Product at the finance AI company Rogo, gave Anthropic three components. The first was measurable improvement on Rogo's internal finance benchmarks. The second was production-grade quality on artifact generation (producing outputs such as PowerPoint decks and Excel models), as graded by Rogo's own finance evaluators. The third concerned the rollout: the deployment had to meet the security, privacy, and compliance bar that Rogo's customers require, and it had to arrive at the speed those customers expect Rogo to move.